Claude Code usage under a member's Claude Console account always has that member as its `actor` in the Usage and Cost Analytics API (beta), whichever sign-in method was used. If Claude Code creates an API key during sign-in, the key lives in the Claude Code workspace and `api_key_id` holds its ID. Following a sign-in without an API key, `api_key_id` is `null`.